**Q: What does "burndown" have to do with data residency? Someone on my team said US-only Claude requests eat our Priority Tier allowance faster.**

Your teammate is right. Burndown is the rate at which usage draws down the tokens per minute (TPM) in your Priority Tier commitment. US-only inference, set with `inference_geo: "us"` on Claude 4.6 and later models, is priced at 1.1x the standard rate, and that multiplier also changes how tokens are counted against capacity. Each token consumed US-only uses up 1.1 tokens of committed TPM.

For example, 20,000 tokens processed with `inference_geo: "us"` count as 22,000 against the commitment. Other pricing multipliers, such as prompt caching, affect burndown rates in the same way. This only matters if you hold a Priority Tier commitment.